**Saving a JSON-defined MCP server to your user configuration**

Claude Code stores an MCP server added through `claude mcp add-json` in the project-specific configuration unless told otherwise. If you would rather have the server in your user configuration, one extra option on the same command changes the destination. For a server called `weather-api`, the option to append is `--scope user`:

```bash
claude mcp add-json weather-api '{"type":"http","url":"https://api.weather.com/mcp","headers":{"Authorization":"Bearer token"}}' --scope user
```